Greg installs commercial doors and spends most of the day on ladders. He can check his phone only occasionally and wants to be interrupted just for messages that can't wait.

In the speed-to-lead skill of Anthropic's Small Business plugin, those messages belong in the Hot bucket, whose action is to route to a human now. A Hot inquiry fits the owner's profile and shows urgency. The skill lists five default signals:

- Explicit timing: "this week," "urgent," "our system is down"
- A named budget or an approved project
- A question about availability or start dates
- A repeat customer or a named referral
- A deal size well above the owner's average

A building manager who fits Greg's profile and asks when he can start would therefore be sorted Hot. Greg's stored criteria can also list his own hot signals beyond these defaults.